**Claude and messy process documentation**

Claude does not need a perfectly formatted process document in order to chart it. It identifies decision points, parallel workflows and conditional logic from narrative descriptions, bullet lists, scattered emails or step-by-step instructions. From these it maps the underlying structure of the process. The user can then keep working with Claude in the conversation to revise and refine the process as needed.